A ski-resort operator runs its internal lift-maintenance assistant on Claude Platform on AWS. The developer is writing a change request and must list which steps leave something permanent behind.

Access Transparency belongs on that list. It records Anthropic personnel access to the data it covers, and once on, it stays on. On Claude Platform on AWS, two actions turn it on: turning on Enterprise Frontier Safeguards (EFS, in beta) for a workspace, or attaching a customer-managed key to the workspace. It takes effect for one workspace at a time, so the change request should name the workspace that each step touches.

If the company offered EFS to its customers, different Access Transparency rules would apply, only in the organization that carries those customers' traffic. The Anthropic account team can confirm which workspaces already have it.